**`OTEL_RESOURCE_INCLUDE_HOST`**

`OTEL_RESOURCE_INCLUDE_HOST` is a setting that arrived in version 2.1.326 of Claude Code, Anthropic's agentic coding tool. Turning it on includes two values, `host.name` and `host.id`, in Claude Code's OpenTelemetry resource attributes. The setting is off by default, so the two host attributes are included through it only after someone enables it.